A freelance web developer updates Claude Code and asks Claude to push a branch. The push ends with `Permission denied (publickey)`, while the same push from his own terminal succeeds.

He has Bash sandboxing on, so Claude's shell commands run in a restricted sandbox. Claude Code v2.1.341 and later hide most of the `~/.ssh` folder from sandboxed commands by default, which keeps Git from loading his key. He fixes this by adding the key file, plus `~/.ssh/config` if he has one, to the `sandbox.filesystem.allowRead` list in `~/.claude/settings.json`. With a key named `work_key`, the entries are:

```json
["~/.ssh/work_key", "~/.ssh/config"]
```

Once the entries are saved, any sandboxed command can read that key, and not only Git. His last step is to check his `sandbox.credentials` and `sandbox.filesystem.denyRead` entries to confirm that the SSH key file is readable.